`PR Steward is already watching this PR.` is the message that claude.ai/code shows when you ask to auto-fix a GitHub pull request that PR Steward is watching. PR Steward is the Claude Code feature that watches pull requests on GitHub. The message means that your auto-fix request failed, and using auto-fix requires turning PR Steward off for yourself.